To see and control AI agent activity across an organization, Claude usage included, a security team can connect an agent governance platform to the Claude Compliance API, which exposes Claude activity data to Claude Enterprise and Claude Platform customers. Willow offers an integration for this purpose. It takes the governance it applies to agents (identities, permissioned tool and skill access, and audit trails) and carries it over to the organization's use of Claude.